**I read a PDF off disk with `read_bytes()` in Python. What form does Claude's `data` field want so that I get citations back?**

It wants a base64 string. Encode the bytes with `base64.standard_b64encode`, call `.decode()` to get a string, and send it in a `base64` source with citations enabled:

```python
import base64
import pathlib
import anthropic

client = anthropic.Anthropic()

pdf_base64 = base64.standard_b64encode(
    pathlib.Path("/path/to/document.pdf").read_bytes()
).decode()

response = client.messages.create(
    model="claude-opus-5-6",
    max_tokens=1024,
    messages=[
        {
            "role": "user",
            "content": [
                {
                    "type": "document",
                    "source": {
                        "type": "base64",
                        "media_type": "application/pdf",
                        "data": pdf_base64,
                    },
                    "citations": {"enabled": True},
                },
                {"type": "text", "text": "Summarize this document."},
            ],
        }
    ],
)
```

The Claude API then extracts the text and cites by page number. The PDF needs extractable text, since a pure scan can't be cited.